A smart home app streams Claude's commands for lights and thermostats. Its parser waits for each command to be marked finished, and once in a while it holds half a command whose finish marker never comes.

The app streams strict tool calls on the Claude API, with `strict: true` making Claude's inputs follow each tool's JSON Schema. A call can end unfinished after part of it has been received. In that case the `tool_use` block, which holds the call, stays open. It gets no `content_block_stop` event, its input is cut short, and no other block comes after it.

A parser that waits solely for `content_block_stop` will never see one for that block. The app should also watch for the end of the stream, treat any block still open as incomplete, and leave its truncated input unexecuted.